**Does the console link in risk detection emails have to be HTTPS?**

Yes. On a self-hosted Claude Managed Agents server, the address used for console links in risk detection emails must begin with the `https` scheme. That address is the `console.url` setting. An administrator who enters a plain `http` address finds the line `console.url is not an https URL` when searching the server log. Replacing it with an `https` address and restarting the server resolves the error.